**Got a response with tool calls in it, but `stop_reason` says `max_tokens`. The blocks are there, so I can just run them, yes?**

The main loop of the Claude API's Python orchestration-mode example, which fans work out to subagents, runs none of them. For each `tool_use` block, a guard placed ahead of the tool names matches first:

```python
match block.name:
    case _ if response.stop_reason == "max_tokens":
        output, is_error = "cut off at max_tokens, so not run", True
```

Neither the Workflow fan-out tool nor bash executes for that response. Each call still receives a `tool_result` carrying its `tool_use_id`, the message "cut off at max_tokens, so not run", and `is_error` set to true. The loop appends those results and goes on to the next request.